# Questions from a new workspace admin about Sealed Safety Data on Claude Platform

These answers cover Enterprise Frontier Safeguards (EFS), which is in beta, as it runs on Claude Platform with customer-owned storage, meaning a bucket in your own cloud account.

**What is Sealed Safety Data?**
It consists of prompts, responses, and model reasoning, encrypted in Anthropic's format. It exists for automated safety monitoring, and your team can't read it even though it sits in storage you own.

**Does it stay in our bucket indefinitely?**
No. It stays for a limited number of days, and EFS calls that span the retention period. On Claude Platform the retention period is up to 28 days.

**What starts the count?**
Sending the request does. The days are measured from the moment you send the request.

**We chose Amazon S3. Should we schedule a job to clear out expired data?**
You don't set up any cleanup. On Claude Platform with an S3 bucket, Anthropic removes the objects itself.

**At what point does Anthropic remove an S3 object?**
An object is deleted once everything inside it is past the retention period. While any of its contents are still within that period, the condition for deletion hasn't been met.

**So nothing in the S3 bucket will ever be older than 28 days?**
Don't assume that. Old versions and some objects stay longer, so the 28-day figure isn't a ceiling on the age of every item in the bucket.